**Q: One of my Managed Agents deployments is paused. What's the API call to get it going again?**

Send a POST request to the Unpause Deployment endpoint of the Claude API:

```
POST /v1/deployments/{deployment_id}/unpause
```

Put the ID of the paused deployment in place of `{deployment_id}`. A deployment, in Managed Agents, is an agent configured with the environment, credentials, initial events and optional schedule it needs to run autonomously. The unpause call is part of the beta API, and Anthropic's example requests include the header `anthropic-beta: managed-agents-2026-04-01`. A successful call returns 200 with the deployment object, so you can inspect its state right away.